**We have an older Zoom Phone integration built on call log fields. If we follow the Zoom plugin's migration scenario, don't we have to give up on our old records?**

No. The call history modernization scenario, in the Zoom Phone skill of the partner-built Zoom plugin for Claude (Anthropic's knowledge-work-plugins repository), makes support for old data part of the job. It describes migrating from legacy call log fields to call history/call element IDs "while maintaining backward compatibility for old records." The migration therefore has two requirements at once: move the integration to the call history/call element IDs, and keep it working with the records that predate the change.